**Where to look for each part of a finished setup**

Four values should be visible once a Linked billing app (Claude Platform, beta) is configured: an identity provider, an **Expected audience**, an operator service account and a default workspace. All four sit on the **Client authentication** tab. The billing scope `billing:attribution` should be on under **Billing**, with **Offline access** also on when you want refresh tokens; both are on the **Permissions** tab. The app's page in the Claude Console should carry no warning about being unable to authenticate.